A gym owner sends members a questionnaire twice a year and already does much of her planning in conversations with Claude. She wants to know whether she can write the questionnaire and read the answers in the same place, without moving back and forth between tools.

The Claude marketplace lists a SurveyMonkey plugin for this, at claude.com/marketplace/plugins/surveymonkey. Its summary line reads "Design surveys, collect responses, and analyze results." According to the listing, users can "Build surveys, analyze responses, and uncover trends in SurveyMonkey—right from Claude," and can "Turn feedback into clear next steps without leaving your workflow." That covers both halves of her job: drafting the member questionnaire, and later looking for trends in what members said. To start, she opens the SurveyMonkey listing and selects "Add to Claude," a link that opens in a new tab.